**Code review: verdict storage in a Python Inference hooks server**

The change under review belongs to an AI security server for Inference hooks, the Claude Enterprise feature in which Anthropic posts each governed request to an organization's HTTPS endpoint and receives an allow or deny verdict. The helper functions and the `store` dictionary are the team's own.

```python
import uuid

def record_verdict(store, action):
    store[str(uuid.uuid4())] = {"action": action}

def build_deny_reason(rule):
    return "SCN-17"
```

**Comment 1: wrong key.** A fresh UUID on each call means nothing in the store recognizes a repeated delivery. Verdict records should be keyed on the `webhook-id` header. Anthropic makes it unique per delivery and sends the same value again on a connection-failure retry. If this function only has access to the parsed body, `request_id` holds the identical value.

**Comment 2: `reference_id` is discarded.** Denials show up in the Activity Feed as `inference_hooks_request_denied` activities that carry the `reference_id` we returned. Unless we save it beside the verdict, we cannot join those activities to our rows.

**Comment 3: the reason is unreadable to its audience.** `deny_reason` is displayed to the end user whose request was blocked. `SCN-17` means something only to us. Say what to change, and stay within 500 characters, since longer text is truncated.

Suggested revision:

```python
def record_verdict(store, webhook_id, action, reference_id):
    store.setdefault(webhook_id, {"action": action, "reference_id": reference_id})

def build_deny_reason(rule):
    return "Your message includes a password. Remove it and send the message again."
```

In the revision, a second call with the same `webhook_id` leaves the first record in place, and each record holds the value needed for the Activity Feed join.